Changing the voice of an ElevenAgents agent, switching its language, rewriting its prompt or replacing its first message can all be done in a conversation with Claude. ElevenAgents are AI voice and chat agents from ElevenLabs. These four kinds of update are among the capabilities that the Claude marketplace listing describes for the ElevenLabs plugin, which links Claude to a user's ElevenLabs workspace.